**If Bedrock sends a stream event that the `anthropic` Python library doesn't recognise, does it still show up in my loop? I log every event for debugging and assumed everything gets passed through.**

That was the 0.x behaviour. When streaming from Bedrock on 1.x, event types that the SDK does not know are skipped instead of yielded, so your loop never sees them and your debug log won't contain them.

Only one such case is known: the `amazon-bedrock-invocationMetrics` frame, which carries invocation metrics. Expect it to be absent from your log after the upgrade. If you do more than log it and actually use those metrics, you lose them on 1.x, and the SDK asks users in that position to open an issue.